`low` is an `effort` value with an unusual property on Claude Sonnet 4.6 and Claude Opus 4.6 when they use `computer_20251124`, the computer use tool version that requires a beta header. It consumes fewer output tokens than disabling thinking entirely. The reason is that fewer mistakes mean fewer retries. Anthropic's internal benchmarking therefore points to `low` as a strong option for cost-sensitive agent loops on these two models.